The Claude Platform page titled "Additional resources" sorts seven links under two headings. "Learning resources" contains five of them: Quickstarts, Courses, Claude Cookbook, Use case guides and Glossary. "Resources for AI ingestion" contains the other two, which are the API primer for Claude ingestion and llms.txt. The page is at https://platform.claude.com/docs/en/about-claude/additional-resources.